`/deadlines`, in the legal-clinic plugin of Anthropic's claude-for-legal repository, warns at configurable thresholds that default to 14, 7, 3 and 1 days before a due date. Overdue items stay flagged until someone explicitly resolves them. At a handoff run through `/semester-handoff`, the deadline list is pulled forward to the next student. The skill gives its reason for this calibration: the supervising attorney is on the hook if a deadline is missed.